The upload succeeded, but the developer of a garden-design service is stuck on the next step. Her Ruby code has sent a seed supplier's PDF to Claude Platform, and she is unsure what to put in the follow-up request so that Claude knows which file she means.

The link is the file's ID. In the Anthropic Ruby SDK (1.64.0 or later, no beta header), the Files API call `client.files.upload` returns an object with an `id`. That value, `file.id`, goes into a Messages API request as `file_id`, inside a source of type `"file"`.

```ruby
require "pathname"

file = client.files.upload(
  file: Anthropic::FilePart.new(Pathname("seeds.pdf"), content_type: "application/pdf")
)

message = client.messages.create(
  model: :"claude-opus-5-6",
  max_tokens: 16000,
  messages: [{
    role: "user",
    content: [
      { type: "document", source: { type: "file", file_id: file.id } },
      { type: "text", text: "List the plants suited to shade." }
    ]
  }]
)
```